**What skills come with Threads Insights - Automations.app?**

Six are included in this Claude marketplace plugin from Automations.app:

- `threads-account-audit` reviews an authorized account's organic analytics.
- `threads-api-readiness` prepares or troubleshoots authorized Threads API analytics access.
- `threads-audience-demographics` interprets available aggregate audience locations or demographic breakdowns.
- `threads-content-experiments` designs a bounded organic test.
- `threads-conversation-quality` assesses whether Threads generated meaningful conversation.
- `threads-discovery-sources` explains where users discovered content, when native Insights shows a source breakdown.

All six names start with `threads-`, and each skill handles a different part of Threads analytics, from getting access set up to interpreting the results.